Getting a GitHub repository or a set of files in front of an agent is either handled for you or left to you, and the sandbox's lifecycle follows the same split. If you prefer that Anthropic manage the mounting and the lifecycle, run the Claude Managed Agents (beta) session in a cloud environment. Taking those tasks on yourself comes with the self-hosted sandbox, the option where tools execute on your own worker.